# Code review: a Python repository link for the Claude Code status line

A status line script receives Claude Code's session data as JSON on stdin, and what it prints appears in the bar at the bottom of Claude Code. A teammate submitted this draft to show a clickable GitHub link there:

```python
remote = subprocess.check_output(['git', 'remote', 'get-url', 'origin'], text=True).strip()
print(f"[{model}] \033]8;;{remote}\a{remote}")
```

**The closing sequence is missing.** Links are built from OSC 8 escape codes in three parts: the opener `\e]8;;URL\a`, the visible text, and the closer `\e]8;;\a`. The draft stops after the text.

**The remote is used unconverted.** An SSH remote starts with `git@github.com:` and needs that prefix replaced by `https://github.com/`. The `.git` suffix should be removed as well.

**The label is the entire URL.** The basename of the converted URL gives just the repository name.

**Nothing handles a failed git call.** If no remote can be obtained, the script should still print the model name.

```python
#!/usr/bin/env python3
import json, sys, subprocess, re, os

data = json.load(sys.stdin)
model = data['model']['display_name']

try:
    remote = subprocess.check_output(
        ['git', 'remote', 'get-url', 'origin'],
        stderr=subprocess.DEVNULL, text=True
    ).strip()
    remote = re.sub(r'^git@github\.com:', 'https://github.com/', remote)
    remote = re.sub(r'\.git$', '', remote)
    repo_name = os.path.basename(remote)
    link = f"\033]8;;{remote}\a{repo_name}\033]8;;\a"
    print(f"[{model}] 🔗 {link}")
except:
    print(f"[{model}]")
```

Anyone porting this to Node.js should note the different escape notation. Where Python writes `\033` and `\a`, the JavaScript template literal uses `\x1b` and `\x07`:

```javascript
const link = `\x1b]8;;${remote}\x07${repoName}\x1b]8;;\x07`;
```